No server-side storage remains after the response, and no path other than standard inference is involved, when a developer adds a system instruction midway through a Claude Messages API conversation. Both properties follow from the feature being a capability of the request's shape. Zero data retention eligibility accompanies it, although Covered Models face restrictions. The feature's name is mid-conversation system messages, written as `role: "system"` entries in the `messages` array.